**Q: Someone in my session started sharing, and I can't work out how to display it in my window. I'm on the Windows build of the Zoom Video SDK. Which object handles that?**

The object is `IZoomVideoSDKShareAction`, and it arrives in the `onUserShareStatusChanged` callback. According to the Windows API reference in the partner-built Zoom plugin (`anthropics/knowledge-work-plugins`), it controls your subscription to a remote share. To render the share to your window's HWND, call `subscribeWithView(hwnd, aspect)`, and call `unSubscribeWithView(hwnd)` to stop rendering. Plain `subscribe()` and `unSubscribe()` start and end the share subscription. All four return `ZoomVideoSDKErrors`. Three getters complete the interface: `getShareCanvas()` returns an `IZoomVideoSDKCanvas*`, `getSharePipe()` returns an `IZoomVideoSDKRawDataPipe*` for raw share frames, and `getShareType()` returns a `ZoomVideoSDKShareType`, such as screen or window.